**We built on Claude Sonnet 5 last summer. Is there a newer Sonnet, and would moving cost us more per token or shrink our limits?**

There is a newer one: Claude Sonnet 5.6 is the current Sonnet model, and Claude Sonnet 5 is now a legacy model. Sonnet 5 still works, though Anthropic recommends that you consider migrating to Sonnet 5.6. The headline numbers stay put when you move. Each model has a context window of 1M tokens and a maximum output of 128K tokens on the synchronous Messages API. Base pricing matches too, at $2 per million input tokens and $10 per million output tokens for both Claude Sonnet 5 and Claude Sonnet 5.6.